Which version of Anthropic's Rust SDK is supported under its security policy? The latest one is marked as supported, and no other version is listed. The answer comes from the one-row supported versions table in the security policy of the Anthropic SDK for Rust, which is kept as SECURITY.md in the GitHub repository anthropics/anthropic-sdk-rust.